Suppose a Claude API application has asked for a summary of messages 1 to 5 and the user sends another question. The application adds the question to the end of the complete history and answers as usual. It does not alter messages 1 to 5 or anything else already recorded, and it does not launch a second summary request yet. A new one may start only after the first has failed or its result has been put into the history. These are the in-flight rules of background compaction, a beta feature.